**Q: I've created my agent and environment with the Python SDK. Which argument turns on loading skills from my GitHub repository?**

No skills-specific argument is involved. In Claude Managed Agents (beta), you create a session that mounts the repository as a `github_repository` resource, and its root `.claude/skills` directory is scanned at session start:

```python
session = client.beta.sessions.create(
    agent=agent.id,
    environment_id=environment.id,
    resources=[
        {
            "type": "github_repository",
            "url": "https://github.com/org/repo",
            "mount_path": "/workspace/repo",
            "authorization_token": "ghp_your_github_token",
        },
    ],
)
```

Here `client` is an `anthropic.Anthropic()` instance. The session must run in a cloud sandbox, and the agent's `read` tool must remain enabled. The repository's skills load without review, so mount only a repository you trust.